**Q: My MCP server is a weekend project, honestly pretty rough, and it has a few known bugs. Will it get pulled from the MCP Registry for that?**

Roughness and bugs will not get it removed. The official Model Context Protocol (MCP) Registry does not take down low-quality or buggy servers, because its maintainers prefer to keep the registry open and leave stricter moderation to subregistries. The line falls at whether the server works at all: non-functioning servers, the completely broken ones, are removed. A server that runs with flaws stays listed, while one that does not function is subject to removal. Subregistries, the downstream registries such as the GitHub MCP Registry, may have their own moderation policies.